Section 9, titled "Desk Settlement Procedure (Live Calls)", is one part of the policy manual of Acme Insurance, a made-up insurer. The manual sits in the system prompt of desk_agent, the eval behind the latency cookbook in the anthropics/claude-cookbooks repository. An adjuster uses the procedure to get a settlement figure on a first-party physical damage claim while the customer is on the line. Its last five steps handle the deductible (9.6), towing and rental (9.7), amounts (9.8), the fraud score (9.9) and the verdict (9.10).